**Commit message, annotated: "Log agent version and trace URL for Managed Agents sessions"**

This commit changes how a Java service starts Claude Managed Agents sessions through `client.beta()`. In the code, `agent` is the object from `client.beta().agents().create(...)` and `environment` is the object from `client.beta().environments().create(...)`.

```java
import com.anthropic.models.beta.sessions.BetaManagedAgentsAgentParams;
import com.anthropic.models.beta.sessions.BetaManagedAgentsSessionAsyncToolsEnabledParams;
import com.anthropic.models.beta.sessions.SessionCreateParams;

var session = client.beta().sessions().create(SessionCreateParams.builder()
    .agent(BetaManagedAgentsAgentParams.builder()
        .id(agent.id())
        .version(agent.version())
        .build())
    .environmentId(environment.id())
    .asyncTools(BetaManagedAgentsSessionAsyncToolsEnabledParams.builder().build())
    .title("Auth module review")
    .build());
System.out.println("Agent version: " + agent.version());
System.out.println("Trace: https://platform.claude.com/workspaces/default/agents/sessions/" + session.id());
```

**Agent reference.** The old code passed `.agent(agent.id())`. The new code builds the typed `BetaManagedAgentsAgentParams` so that it names a specific version, reading both `.id()` and `.version()` from the created agent.

**Import location.** Despite "Agent" in its name, `BetaManagedAgentsAgentParams` belongs to `com.anthropic.models.beta.sessions`, as do the other two imports. Classes such as `BetaManagedAgentsModel` and `BetaManagedAgentsAutoPolicy` are in `com.anthropic.models.beta.agents`.

**Other builder calls.** `SessionCreateParams.builder()` also receives `.environmentId(...)` for the environment's ID, `.asyncTools(...)` for async tools and `.title(...)` for the session's title, and the built params are the argument of `client.beta().sessions().create(...)`.

**Trace line.** `session.id()` supplies the last path segment of the URL. Our API key is in the Default workspace, so `default` stays. Deployments whose key is in another workspace must replace `default` with that workspace's ID.